**What can be dropped once a slow call is over?**

Less than one might expect. If a later result of the call still appears in `messages`, the call itself and its first result must remain. The tool's definition cannot go at all: any subsequent request in the conversation that omits it gets a 400 error. During the run, nothing about the call is removed, neither the call nor any result. These retention rules apply to async tool calls on the Claude API (custom tool calls answered first as running). To keep Claude from using the tool again, use mid-conversation tool changes.